**Can I give my agent's web fetching an allowlist and also a blocklist for a few sites?**

Not both at once. The `web_fetch` tool override in Managed Agents offers `allowed_domains` and `blocked_domains`, and the two cannot be combined, so choose one. With `allowed_domains`, the tool fetches a URL only when its host is a listed domain or a subdomain of one. With `blocked_domains`, it never fetches from a listed domain or any of its subdomains.

```json
{
  "type": "agent_toolset_20260401",
  "configs": [
    {"name": "web_fetch", "allowed_domains": ["example.com"]}
  ]
}
```

Because subdomains match, this list also permits `docs.example.com`. The entry belongs in the `tools` array of the Claude API's Create Agent request (`POST /v1/agents`), which is in beta and needs `anthropic-beta: managed-agents-2026-04-01`.